**`BetaBrowserStateChange`**

`BetaBrowserStateChange` is a union type in the beta Messages API of the Claude platform. A value of this type is one of four kinds: `BetaBrowserStateChangeTabOpened`, `BetaBrowserStateChangeDownloadStarted`, `BetaBrowserStateChangeDownloadCompleted` or `BetaBrowserStateChangeDownloadFailed`. As the names show, one kind concerns an opened tab, and the remaining three concern a download that started, completed or failed.